# Worked example: Auto mode rules for a support team on Claude Desktop on 3P

A support team wants Claude to work in its ticket tracker freely and to stay away from publishing packages. The administrator expresses this in `autoModeRules`, the key that feeds rules to the safety classifier that reviews Claude's actions in Auto mode.

```json
{
  "autoModeRules": {
    "environment": [
      "$defaults",
      "Key internal services: the ticket tracker at tickets.example.corp"
    ],
    "allow": [
      "$defaults",
      "Creating and updating tickets in the ticket tracker is allowed: routine support work"
    ],
    "hard_deny": [
      "$defaults",
      "Never publish a package"
    ]
  }
}
```

All three lists open with `"$defaults"`, since any of them could otherwise replace the built-in rules.

The publishing rule sits in `hard_deny` on purpose. On Claude Desktop 19.39161.1 or later, Claude Code usually asks the user about a command the classifier blocked in a Code session, even one blocked by a `soft_deny` rule, and the user can allow it. It skips that question for a `hard_deny` block, except after repeated blocks, when it asks about any blocked call. Had the team needed a tool blocked with certainty, the administrator would have used `disabledBuiltinTools`, because a model applies these rules and an `allow` rule can overrule a `soft_deny` rule.

Before rollout she proofreads the member names and checks that the JSON doesn't exceed 16,384 characters, because a value that Claude Desktop can't read turns Auto mode off until it is fixed.

For the test, she adds `"Never run the logger command"` to `hard_deny` on one device, quits and reopens Claude Desktop, and starts a session in Auto mode. She asks Claude to run that harmless command and checks that the classifier blocks it.